The preserved-thinking check in the Claude API, also called the prefix check, asks whether the conversation before a replayed `thinking` block is unchanged. It is indifferent to the choice between two ways of adding text after tool output: a `text` block after the last `tool_result` in the `user` message, or a mid-conversation system message. Both only append. The choice still matters for another reason on Claude Sonnet 5.5 and Claude Haiku 5.5, which can ignore a system message placed right after a tool result, so a user's words go in the `text` block.